To obtain an `applicationToken` from the AWS CLI while setting up zero data retention (ZDR) for your customers on Amazon Bedrock, submit an access request for the AWS account. Not every account is offered the program. For one that isn't, AWS returns `ResourceNotFoundException`, and your Anthropic account team needs to receive that account's ID from you. The request names the `anthropic-zdr-platform` program and is made with this command:

```bash
aws bedrock start-trusted-access-program-account-application \
  --program-identifier anthropic-zdr-platform \
  --region us-east-1
```